**Q: Odd one: streaming on a message thread, half a tool call came through, then an `error` event killed the stream. Did I send something invalid?**

Not necessarily. With Claude Opus 5.6 and Claude Sonnet 5.6, a stream on a message thread that has already sent part of a tool call ends with an `error` event when the output fails to match the schema. Your request is still valid in that situation.

Treat the event as you would `stop_reason: "schema_enforcement_failed"`, the value these models normally use for a structured-output failure. Drop what the stream delivered and do not run the partial tool call. If you resend, do it as a new thread, and remember that server tools can run again.